**Q: Once the new machine is set up, I can just drag the exported Claude Office add-in folders back to where Office keeps them, right?**

That won't work. The export scripts in the `claude-for-msft-365-install` plugin relabel the folders so that people can read them, grouping by Office app on macOS or by signed-in account on Windows and then by website. Neither layout mirrors the real paths.

On macOS the actual locations are nested under salted hashes. On Windows they are nested under `…\2\[n]\EBWebView\Default\`. Because the export's structure doesn't match those locations, copying it back over them does not restore the data, and Anthropic cannot restore it into the add-in either.